**Briefing: Model Hardware Standard research preview**

**Date and status.** On Aug 27, 2026, Anthropic's Claude changelog announced that the Model Hardware Standard (MHS) was available as a research preview. The entry carried a Beta label and was filed under the Engineering department.

**What was released.** Anthropic summarized MHS as "A shared specification for AI agents to safely operate lab and manufacturing devices." It is a specification, and its subject is physical equipment operated by AI agents.

**Who could use it.** The preview was opened to a first group drawn from two kinds of organization: scientific research labs and advanced manufacturers. These correspond to the two settings that the specification covers, the lab and manufacturing. Access was by application, so an interested organization had to apply rather than simply begin using it.

**The claimed benefit.** According to Anthropic, MHS shortens integration work. A job that usually takes weeks or months is cut to hours or minutes. This is the company's claim about the standard at the time of the preview.

**A warning attached to the release.** In the same changelog entry, Anthropic noted that Claude's spatial and physical reasoning has limits that still require expert oversight. No particular Claude model version was named in that warning.